To make Claude Code send its requests to Microsoft Foundry, it needs a switch turned on and a way to find your Azure resource, given either as a name or as a complete base URL. In PowerShell, with `{resource}` replaced by your resource name:

```powershell
$env:CLAUDE_CODE_USE_FOUNDRY = "1"
$env:ANTHROPIC_FOUNDRY_RESOURCE = "{resource}"
# Or provide the full base URL:
# $env:ANTHROPIC_FOUNDRY_BASE_URL = "https://{resource}.services.ai.azure.com/anthropic"
```

Bash and Zsh users write these with `export`. The name goes in `ANTHROPIC_FOUNDRY_RESOURCE`, the URL alternative in `ANTHROPIC_FOUNDRY_BASE_URL`, and the switch is `CLAUDE_CODE_USE_FOUNDRY`.